**Write access in the Spend Limits API**

Within a Claude Enterprise organization, the Spend Limits API writes spend limits at exactly one level: the individual member. Such a limit is called a per-user override, and `POST /v1/organizations/spend_limits` creates it. The API can't set the default for a group, for a seat tier or for the organization as a whole. An administrator configures those three defaults in claude.ai Organization settings. The API is offered to Claude Enterprise organizations only, so Claude Platform (Claude Console) organizations can't use it.